**`claude_code.user_prompt` as a SIEM delivery check in Claude Code**

`claude_code.user_prompt` is the event to look for when confirming that Claude Code's OpenTelemetry events reach a SIEM. Submit a prompt in a session running under the SIEM export configuration, then search the SIEM for that event. If nothing arrives, start Claude Code with a debug log:

```bash
claude --debug-file <path>
```

Open the log written to that path and look for `[3P telemetry]` export errors, where 3P means third-party.